An application that already processes Claude's tool requests in a plain loop, top to bottom, does not have to be rewritten for concurrency when a response brings several of them. The Claude API leaves the choice with the developer: all at once, one at a time as listed, or partly each. That freedom covers the `tool_use` blocks of parallel tool use generally. It does not extend to batched calls of the computer use tool or the browser use tool, which must run in order.